**Q: For safety I planned to send both `status: "failed"` and `is_error: true`. They agree, so what's the harm?**

The combination isn't allowed. On the Claude Messages API, a `tool_result` block can have `status` or `is_error` but never both, whatever the values. That includes matching values, and it includes `is_error: false` next to a `status`. Since `status: "failed"` already means the same as `is_error: true`, pick one:

```json
{ "type": "tool_result", "tool_use_id": "toolu_04", "status": "failed", "content": "The upload timed out." }
```

With either form, `content` must be text and can't be empty. In batch processing, `status` isn't available on `tool_result` blocks at all.